"Explain the why" is a revision principle in skill-creator, Anthropic's skill for building skills in the claude-plugins-official repository. It tells Claude to try hard to give the reasoning behind everything a skill asks the model to do. The skill's argument is that today's LLMs are smart, have good theory of mind, and can go beyond rote instructions when given a good harness. The principle also covers feedback that is terse or frustrated: Claude should still work out the task, what the user wrote and why they wrote it, then transmit that understanding into the instructions.